**Worked example: declaring a coding agent with the Anthropic Terraform provider**

The beta `anthropics/anthropic` Terraform provider can manage the two Claude Managed Agents resources that this example's sessions use: an agent and the environment it works in. This configuration declares both.

```hcl
resource "anthropic_beta_environment" "dev" {
  name   = "my-dev-env"
  config = { cloud = { networking = { limited = {} } } }
}

resource "anthropic_beta_agent" "assistant" {
  name  = "Coding Assistant"
  model = { id = "claude-opus-5-6" }
  tools = [{
    agent_toolset_20260401 = {
      default_config = { permission_policy = { auto = {} } }
      configs = [
        { web_fetch = { enabled = false } },
        { web_search = { enabled = false } },
      ]
    }
  }]
}

output "agent_id" { value = anthropic_beta_agent.assistant.id }
output "environment_id" { value = anthropic_beta_environment.dev.id }
```

The environment is a cloud environment with limited networking. It starts with an empty `limited` object, and `allowed_hosts`, `allow_package_managers` or `allow_mcp_servers` go in only when the job requires them.

The agent runs `claude-opus-5-6` with the agent toolset, and its two web tools are switched off. Notice the shape of the permission policy. The Claude API expresses it as `{"type": "auto"}`, while the provider turns the type into a key and takes `{ auto = {} }`. Each `configs` entry follows a similar pattern, with the tool's name as the key. The `auto` policy affects your application too, since a tool call can pause until your client approves or denies it.

The two outputs exist because applying this configuration starts no session. Sessions come from the application, or from a deployment acting on its schedule, so the configuration exposes the agent ID and environment ID that a session needs.